Each entry in the `data` array of Claude's Usage and Cost Analytics API (beta) is a row for one combination of the dimensions named in `group_by[]`, which accepts up to five. A row holds its period in `starting_at` and `ending_at`, all dimensions in `group`, and metrics in `usage` (or `cost` on the cost endpoint). With neither `group_by[]` nor `time_bucket_width`, as in this Python SDK call, one row totals the range:

```python
import anthropic

client = anthropic.Anthropic()

rows = client.beta.organization.analytics.usage.list(
    starting_at="2026-09-01T00:00:00Z",
    ending_at="2026-10-01T00:00:00Z",
)
```